**Q:** Threat-modeling question. Our agent uses async tools on the Claude Messages API, payments need a recorded approval, and payees come from a list we maintain. What can an attacker who controls an email body still achieve?

**A:** They can't get past those checks, since tool output has no way around what your own code enforces. They can still influence Claude's choices inside the allowed set: which approved step it takes, which listed value it uses, and when. If two payees are on your list, injected text might steer Claude toward the wrong one. Late results, sent after a first `tool_result` with `status: "running"`, raise the chance that fake text passes as real. Three practices lower this risk without removing it: treat all tool output as untrusted, say where third-party text came from, and escape its angle brackets.